**If I switch `web_fetch` off and the agent tries to call it anyway, does my `auto` policy get to judge that call?**

No policy is consulted. When an agent in Claude Managed Agents names a tool that isn't enabled in the session, the server denies the call without evaluating any permission policy. The tool-use event shows `evaluated_permission: "deny"` and has no `evaluation` object, which is the object that normally names the policy behind an outcome.

That makes it distinguishable from a denial under `auto`, which includes an `evaluation` with `"type": "auto"` and a `reason_code`. Code that reads `evaluation` on denied calls should check that it exists first. Events recorded before the `evaluation` field existed also lack the object, so its absence alone doesn't prove that a tool was disabled.